A millwright is looking at a press that stopped mid-cycle. Nobody is sure why it stopped, and a part may still be under load. He asks whether a warning should wait until the cause is clear.

The breakdown-diagnosis skill in Claude for Manufacturing says it should not. Claude is told never to leave the `safety_flagged` field off because the diagnosis is uncertain, since an uncertain stored-energy hazard is a safety implication.

The rule also runs the other way: Claude must never set the flag on a feeling. The skill lists specific safety triggers, such as stored energy, a defeated guard or an electrical fault. When none of them is shown, `safety_flagged` is false and `safety_reason` says "none of the safety triggers shown". Even then, the diagnosis still opens with the skill's lockout reminder.